Later proposals can match an earlier one only if its layout is kept. For an owner who started without a template and ended up with a proposal that came out well, Claude is instructed to ask, once, whether to save that layout as the owner's standard proposal template, and to store it only on agreement. The instruction belongs to the proposal-builder skill in Anthropic's Small Business plugin.